**Worked Example: Auditing the Task Design of an 800-Case Eval**

A developer has an eval with 800 cases for a Claude API application and asks for a review of its task design. That part of an audit examines what the cases ask, what is treated as correct, and whether the full set can separate the systems under comparison.

The reviewer reads the harness and grader code in full, which is feasible. Reading 800 cases inline is not, so the case set gets three tiers of attention. First comes a script of programmatic checks over all 800.

For the second tier, the reviewer needs a sample of between twenty and fifty cases and picks forty. These cases have a `tags[0]` field, so the draw is stratified across its values. Without that field, the draw would have been uniformly random. The reviewer applies per-case checks to the forty and recommends that the developer read a handful of raw cases as well, since human reading catches problems that no checklist does.

At 800 items the set is beyond a few hundred, so the third tier applies: a per-case LLM auditor. Each case goes to a model in its own isolated call with a tight audit prompt, the call returns a structured verdict, and the verdicts are aggregated. The cost is about 800 cheap-model calls, so the reviewer gives an estimate and asks before starting.

The findings go back as observations and suggestions. If one category dominates, the reviewer notes it and proposes rebalancing without declaring the set wrong, because an eval's author almost always has context that explains such choices.